**When a key-policy error appears on Claude Platform on AWS**

A faulty key policy on a customer-managed encryption key (CMEK) shows up as an error in the response to the very request that attaches the key to a Workspace. Claude Platform on AWS behaves this way because it checks the key against that specific Workspace during attachment. The key being checked is the one passed in `external_key_id`, for example in a beta Create Workspace call to `POST /v1/organizations/workspaces`.